A game studio signed up for Claude last week. Its technical director wants programmers to have a coding assistant and the writers and producers to have chat, and he wonders whether he must order different licenses for each group.

Newly signed Claude Enterprise contracts use the single Enterprise seat, which includes Claude Code, Cowork, Chat and more. Programmers and writers therefore hold the same seat. The seat fee gives each person access to Claude on web, desktop, and mobile, plus Claude Code and Cowork. It is priced per user per month and billed annually, and it includes no usage: every token the team consumes is billed separately at standard API rates. The older seat types (Chat, Chat + Claude Code, Standard and Premium) are not available for new contracts.